# Decision guide: `claude plugin validate` or the portal's Validate button?

Two tools with similar names can check a plugin that is headed for the Claude plugin directory. One is a command in Claude Code, Anthropic's command-line coding tool. The other is a button in the directory's developer portal.

**You want to know whether your files are well-formed before you push.** Use the command, which is optional and needs Claude Code installed. From the folder that holds the plugin folder, run:

```bash
claude plugin validate ./your-plugin
```

It looks for syntax and schema errors. The line `✔ Validation passed` means that it found no problems; otherwise it names the file and field of each error or warning.

**You want to know whether the plugin meets the directory's requirements.** Use the portal's **Validate** button. The command does not look at those requirements, so it cannot tell you whether a README or license is missing or whether the plugin's name is already taken. The button, found in the plugin submission form at claude.ai/directory/manage, checks them.

**You can't submit plugins yourself.** The developer portal is open only to people who can submit. Ask one of them to run **Validate** on your behalf.

**You want the security scan.** It belongs to a later stage. The portal checks a plugin's files at two points before listing it: validation is the first, and the second is a scan that runs after submission and includes the security scan.